**My notes from launch say caching saves 82% on Claude Sonnet 5.5, but a teammate quotes 86%. Who's right?**

Both numbers are real, and they use different prices for the same sessions of Anthropic's 20-issue triage job. At Claude Sonnet 5.5's launch cache-read price of $0.20 USD per million tokens, prompt caching saves 82%. At list prices as of October 12, 2026, the saving is 86%, ranging from 86% to 87% across three sessions run with the 5-minute cache and no pauses.

Claude Sonnet 5 saved 83% on the same job, so the rise to 86% comes from Claude Sonnet 5.5's lower cache-read price. Your teammate's figure is the more recent one.